Rocket Money uses Claude to check the agentic actions taken by its assistant Rowan. Chase Adams, VP of AI Engineering, told Anthropic that Claude classifies whether an agent actually completed the work, for example whether a cancellation succeeded. If it did not, the agent classifies why not. The case is then handed off to a human in the loop, who decides what happens next.